Launch day for a meal-delivery site is close. The two teammates listed as testers can log in with their Claude accounts, but a friend outside the company tries the same button and can't get in. The developer starts hunting for a bug.

The cause may be the app's state rather than the code. With Sign in with Claude, which is in beta, a newly registered OAuth app starts in testing. While it is in testing, only its test users can sign in.

Opening the app to any Claude user takes two steps: the developer publishes the app, and Anthropic reviews it. The meal-delivery team should put both on the launch plan, since customers who aren't test users can't sign in to an app still in testing.